**"Can't check your organization's policy" in Claude for Word**

*Seeing this today on a document that worked fine before. Did someone relabel my file?*

This message is about the list, not about your file's label. On Enterprise plans, an organization can keep a list of Microsoft Purview sensitivity labels that the Claude Office add-ins do not work with. In Claude for Excel, PowerPoint, and Word, "Can't check your organization's policy" shows when two things are true: Claude could not load that list, and your device already knows that your organization blocks labels. Check your connection, then select "Try again". A document that has a blocked label shows "Claude is unavailable for this document" instead.